The beta Remove a Telemetry Destination Workspace endpoint in the Claude API turns export on, not off, when the destination has an `exclude` list. Workspaces on an `exclude` list are held back from the destination. After `DELETE /v1/organizations/telemetry_destinations/{destination_id}/workspaces/{workspace_id}` takes a workspace off such a list, its spans start going to the destination. Only under `include` does removal make a workspace's spans stop.